An IT administrator at a logistics company has copied one group identifier out of an old ticket and wants to know what that group is called today. She has no interest in any other group, only this one record.

The Get RBAC Group endpoint of the Claude API fits this job, because it retrieves a single RBAC Group of an organization when given that group's ID. She places the ID at the end of the path and sends a GET request:

```
GET /v1/organizations/rbac_groups/{rbac_group_id}
```

The response is a `BetaRBACGroup` object describing that group, and the example response includes its `name` and `role_ids`. One condition applies before she starts: the whole RBAC Groups API, this endpoint included, is available to Claude Enterprise organizations only. Her company has to be a Claude Enterprise organization for her to use it.